**Can Claude get a reply to a call while my report-building tool is still running?**

*The job is slow, and I'd always understood that each call gets exactly one result, sent when the work is done.*

Async tool calls in the Claude API work differently. A `tool_result` block, your reply to a `tool_use` block, has an optional `status` field. With it, you answer a slow custom tool's call before the tool finishes, then deliver the actual output in a later `tool_result` block.

Placement matters for both. The first block must immediately follow the assistant message that made the call, and later blocks for that call go in later messages. The field isn't the whole setup: Anthropic's "Make tool calls async" guide gives its values and what else the request and your loop need.